**Q: Can Confluence convert any body format into any other? I have content in `editor` format and want `view`.**

No, only certain pairs are supported, and `editor` to `view` is not among them. The confluence plugin's API reference in Anthropic's claude-tag-plugins repository lists these conversions for the v1 endpoint `POST /rest/api/contentbody/convert/async/{to}` in Confluence Cloud:

- From `atlas_doc_format`: to `editor`, `export_view`, `storage`, `styled_view` or `view`.
- From `storage`: to `atlas_doc_format`, `editor`, `export_view`, `styled_view` or `view`.
- From `editor`: to `storage` only.

The input format goes in the request body's `representation` field, and the target format replaces `{to}` in the path. Only `atlas_doc_format`, `storage` and `editor` appear as inputs; `view`, `export_view` and `styled_view` appear only as targets.